Rafael pastes stack traces into Claude Code and has a script that pulls the first error line out of each message. On some pastes the script returns an odd tag instead of the error.

The script is a `UserPromptSubmit` hook, run before Claude processes a prompt. Besides the common input fields, it receives `prompt`, which holds the submitted text. A paste that collapsed to a `[Pasted text #N]` placeholder arrives expanded in place, so the hook sees the full trace. In sessions where Claude Code marks pasted text for Claude, the expanded text is wrapped between two extra lines:

```text
<pasted_content id="…">
(the pasted stack trace)
</pasted_content id="…">
```

Rafael's parser was picking up the opening line. A hook that parses `prompt` has to account for both marker lines, for example by skipping them, and should also handle sessions where they are absent.